**Q: I remember the MCP spec saying list results "MAY change over the lifetime of the connection." So my server can give each connection its own tool list, can't it?**

Not under SEP-2567 (created 2026-03-11), which re-scopes that wording as part of removing sessions from the Model Context Protocol. Results of `tools/list`, `resources/list` and `prompts/list` MAY change over time, for example when a server deploys a new version or when a user's plan or granted scopes change. They MUST NOT vary per-connection, and they MUST NOT vary as a side effect of other requests on the connection. Varying the list by the authorization presented on the request is still allowed. SEP-2567 is Final and records the accepted design; the current MCP specification holds the authoritative requirements.